**Learning which shortcuts a team really uses**

Dmitri leads developer experience at a logistics company. His team's agent, written with the TypeScript Agent SDK, offers many typed shortcuts that turn into prompts, and he wants usage numbers before he retires any of them.

The `UserPromptExpansion` hook event reports them. The callback receives a `UserPromptExpansionHookInput` with `hook_event_name: "UserPromptExpansion"`. Its `expansion_type` is either `"slash_command"` or `"mcp_prompt"`, which separates slash commands from MCP (Model Context Protocol) prompts. The input also carries the strings `command_name`, `command_args` and `prompt`, along with an optional `command_source`.

```typescript
const usage = new Map<string, number>();

function tally(input: HookInput) {
  if (input.hook_event_name !== "UserPromptExpansion") return;
  const key = `${input.expansion_type}:${input.command_name}`;
  usage.set(key, (usage.get(key) ?? 0) + 1);
}
```

If Dmitri later groups results by `command_source`, his code has to allow for entries where that field is absent.